**Does `sent_by_user_id` on Claude's reply tell me which person it was answering?**

No. In a Compliance API remote session transcript (Claude Enterprise organizations), every assistant message has `sent_by_user_id` set to `null`. The field describes who sent a message, and it is populated only when three things hold: the session is owned by an agent, the message has the `user` role, and the sender is attributable. In that case it records the user who sent that particular message.

Everywhere else you get `null`. That includes user messages in an agent-owned session whose sender can't be attributed, and messages in sessions that aren't agent-owned. Code that displays senders should handle the `null` case on user messages as well as on replies.